Zoom Agentic Search is described on its Claude Marketplace listing as "Permission-aware by design." The description has two parts. First, retrieval, the step in which the product pulls in material to answer a question, respects the permissions that the user already has. Second, retrieval comes with admin controls. The product is an AI enterprise search tool powered by Claude.